**Password-protecting a plugin ZIP before publishing**

*Our build tool can encrypt archives and offers several compression methods. Does the Plugins API care which options I pick?*

It does. An archive sent to the Claude Enterprise Plugins API cannot be encrypted, and DEFLATE and STORE are the only compression methods it accepts. Symbolic links inside the archive are also refused, so check that your tool stores real files.

Look at the contents as well. No file in the upload may have a name ending in `.zip`, which rules out something like a nested `templates.zip`. Packaged MCP servers are allowed, so files with the `.mcpb` or `.dxt` extension can stay. Breaking any of these rules when you create a plugin or a version gets a `400`, and nothing is stored.